A coding agent on Claude Opus 5.6 reads files and runs tests through tools. Every so often, deep into a long task, the recap it was supposed to receive comes back empty. The agent relies on threshold compaction, the beta Messages API feature (header `compact-2026-01-12`) that summarizes older context when input tokens hit a trigger.

This is a known limitation of requests that include `tools`. During the internal summarization step, the model occasionally calls a tool when it should write a summary. The response then holds a `compaction` block with `content: null`. Code that rebuilds the history should check for that first. In Python, with `response` returned by `client.beta.messages.create`:

```python
compaction_block = next(
    (block for block in response.content if block.type == "compaction"), None
)
has_summary = compaction_block is not None and compaction_block.content is not None
```

Replace the history only when `has_summary` is true. To prevent the failure, set `instructions` to a prompt that forbids tool calls.